**Choosing a peer group of five to seven companies**

A peer set of 5-7 companies is what an earnings preview compares its subject against, and only public competitors judged most relevant make the list. Candidates come from a call to `get_competitors_from_identifiers` with `competitor_source="all"`, after which Claude narrows the results to that range. Selecting peers this way opens Phase 3, Competitor Analysis, in the S&P Global plugin's `earnings-preview-single` skill, found in the anthropics/financial-services GitHub repository.